`DISABLE_TELEMETRY` and `DO_NOT_TRACK` change how Claude Code auto-connects sessions to Remote Control. With only one of these variables set, neither your organization's admin default nor Claude Code's own default connects your sessions automatically. You can still opt in. Confirm first that your Claude Code version meets Remote Control's requirement for these variables, then check that your organization doesn't require Trusted Devices. If both hold, run `/config` and turn on **Enable Remote Control for all sessions**. When something else blocks Remote Control, such as `CLAUDE_CODE_DISABLE_FEATURE_FLAGS` or an LLM gateway, check the Remote Control requirements instead.